**Q: What does the orchestrator-workers cookbook example actually print when you run it? One description or several?**

Several. In the Claude Cookbook orchestrator-workers tutorial (Python, published December 19, 2024), a central "orchestrator" LLM reads the task and decides at runtime which subtasks to hand to "worker" LLMs. The sample run sent one request, "Write a product description for a new eco-friendly water bottle", and got back three separate outputs:

- Approach 1: TECHNICAL-SPECIFICATIONS
- Approach 2: LIFESTYLE-EMOTIONAL
- Approach 3: BENEFIT-PRACTICAL

The orchestrator picked those three types and wrote a description for each, and every worker's output followed its assigned type and description. The names were not hardcoded. The orchestrator prompt asks for 2-3 distinct approaches and shows "formal" and "conversational" in its XML format example.